When a drone-survey firm's endpoint was flaky for an afternoon, its developer wanted to see when Anthropic had tried each notification about the mapping-report agent. She logged the time field from the JSON body, and every repeat of an event showed the same moment.

That field, `created_at`, records when the event itself occurred. In Claude Managed Agents webhooks, which are the signed POSTs Anthropic sends when a resource changes state, the clock for a delivery attempt is the `webhook-timestamp` header. It comes on every delivery, next to `webhook-id` and `webhook-signature`. A Flask route using the Python SDK can log it after verification:

```python
event = client.beta.webhooks.unwrap(
    request.get_data(as_text=True),
    headers=dict(request.headers),
)
log_attempt(event.id, request.headers["webhook-timestamp"])
```

Since `event.id` stays the same across retries, grouping the log by it lists the attempts for one event. `unwrap()` also rejects payloads more than about 5 minutes old.